Ben is the only administrator at a small startup, and everything lives in one Google Cloud project: the app, the staging machines, and the VM that relays Claude sessions' requests. He wants sessions to redeploy staging for him.

That VM runs Claude Code's self-hosted Agent Proxy. When sessions call cloud services through an `aws_credentials` or `gcp_access_token` entry, the calls run as the proxy's own cloud identity. That identity must not be allowed to manage VMs or deploy or run code in any AWS account or Google Cloud project that has any of these:

- The proxy
- Its identity
- Its secrets
- A runner
- The orchestrator

Ben's single project holds the proxy, so he can't grant deploy rights there. He would need staging in a project holding none of the five, and he must apply the Google Cloud role limits before adding Compute Engine to the entry's `allowed_hosts`.